**Q: Minimum materials needed to build a design system in Claude?**

One piece of source material is enough. Claude builds a design system (your brand's colors, typography, components, and layout patterns) from at least one of these:

- A codebase with your design system or component library
- A slide deck or document that reflects your visual identity
- Brand guideline assets, such as logos, color palettes, and typography specs

A codebase isn't required, so a team with only a branded deck can start from that. Adding more sources gives Claude more to work with. The feature is in beta on Pro, Max, Team, and Enterprise plans, and on Team and Enterprise it must be on for your organization.